A marketing coordinator at a furniture shop is writing a one-page guide for colleagues who will post to Pinterest from Claude. He needs the exact names of the pieces that come with the plugin so that the guide matches what colleagues will see.

MakeBox for Pinterest, listed in the Claude marketplace, includes these named components:

- connect-pinterest handles accounts, plans, the monthly Pin allowance and errors.
- create-pin writes and publishes or schedules one Pin after approval.
- manage-boards organizes boards, sections and existing Pins.
- pinterest-insights reads analytics, top Pins and trends.
- pinterest-workspace opens a panel beside the chat when the client supports MCP Apps.
- plan-pin-schedule plans a content calendar and manages the queue.

The listing shows a seventh item separately, makebox-pinterest-manager, which it describes as a Pinterest content manager for the user's own accounts.